**Exact-match and substring graders: rigidity**

Exact-match and substring graders score an eval output by comparing its text with an expected answer. In evals of Claude applications they can be overly rigid, rejecting a right answer over whitespace, casing, `4` vs `4.0`, markdown fences, units, thousands separators or a sentence wrapped around the answer. There are two fixes: normalise both sides before comparing, or accept a small set of equivalent forms.